The reason `scan_unavailable` in the Claude Plugins API has two possible meanings: this version's content scan could not run, or results are unavailable at the moment. In the second case every scanned version in the response shows it, even one whose scan is `completed`. To tell them apart, read the version again after a few minutes, then list the plugin's versions, acting on any changed result. If another scanned version shows something else, this version needs a new scan. If none does, do not upload; repeat the check. The `ce-plugins-2026-09-01` beta spells the value with hyphens.